**Rescuing half-finished edits after a machine dropped offline**

Tunde maintains firmware for greenhouse sensors. His workshop PC lost its connection over the weekend, and on Monday the terminal where he ran `claude remote-control` reports that his sessions ended while the machine was offline and the environment was cleaned up on the server. He had changes that were never committed, and he wants to keep working.

The ended Remote Control sessions can't be resumed, but Claude Code's recovery has two steps. First, Tunde reads the lines under the message. When Claude Code lists kept worktrees there, he opens them and picks up any uncommitted work. If no worktrees are listed, he skips that step. Second, he starts a fresh environment:

```bash
claude remote-control
```

That command creates a new environment in place of the one the server cleaned up.